An analyst reviewing his firm's Claude setup asks a pointed question: if every request is already checked for harm, what could slip through? His firm is on legacy zero data retention (ZDR).

Customers on legacy ZDR are protected by Claude's classifiers, which are Anthropic's real-time safeguards. They screen individual requests to assess whether each one might cause harm. The limit lies in the word "individual." According to Anthropic, sophisticated attacks generally occur across multiple queries, and any single request might look harmless in isolation. Screening one request at a time therefore may not reveal the larger pattern. Anthropic addresses this gap with a second layer, automated safety monitoring, which Enterprise Frontier Safeguards (EFS) provides without Anthropic storing customer data.